A grant-tracking tool for small charities needs summaries of long PDF reports. The developer has been copying text out of each report and pasting it into the prompt by hand.

With the Claude Files API, the tool uploads the PDF or text file and refers to it in a Messages API request. The user message holds two content blocks: a `text` block with the question and a `document` block whose `source` has type `file` and the upload's `file_id`. This example uses the Anthropic Python SDK 0.124.0 or later and `claude-opus-5-6`:

```python
import anthropic
from pathlib import Path

client = anthropic.Anthropic()
uploaded = client.files.upload(file=Path("report.pdf"))

response = client.messages.create(
    model="claude-opus-5-6",
    max_tokens=16000,
    messages=[{
        "role": "user",
        "content": [
            {"type": "text", "text": "Summarize the key findings in this report."},
            {"type": "document", "source": {"type": "file", "file_id": uploaded.id}},
        ],
    }],
)
for block in response.content:
    if block.type == "text":
        print(block.text)
```

The loop prints the text blocks of the reply.